Applications that reach Claude through Amazon Bedrock's `InvokeModel` or `Converse` API are calling the `bedrock-runtime` endpoint, and that endpoint has its own form of model ID. To send those calls to Claude Sonnet 5.6, the application needs the Bedrock form of the name, which is longer than the Claude API's `claude-sonnet-5-6`. The value to use is `global.anthropic.claude-sonnet-5-6`.